Rafael, a help desk lead, sees two puzzling patterns in Cowork events from staff laptops. One machine sends Claude's answers though he only asked for prompts, and an old machine sends text though he configured nothing on it.

His organization has no saved **Content capture** selection, so the `otlpContentCapture` device key governs Cowork monitoring (Team and Enterprise plans) for sessions on a user's computer. On current versions of Claude Desktop:

- Key not set, or set to `[]`: events carry metadata only.
- Key set to a list: by default, events carry the listed categories' content, plus model response text when `userPrompts` is listed.

That explains the first laptop. The second fits an exception: on first-party deployments, some older Claude Desktop versions send user prompt text, model response text, and `toolDetails` content when the key isn't set.